After restoring a Linux host from backup, the developer of a youth football league's fixtures app cannot tell whether the client container for its Claude connection is still the one originally deployed. Eyeballing file dates has settled nothing.

The app uses an MCP tunnel in Claude Enterprise, and each release lists a digest, a `sha256:` identifier, for every component. In release 3.0.0 of December 15, 2026, the tunnel client image was `tunnel-client` `v0.4.9`, with this digest:

```
sha256:c2c8d7e0b49f5cd892d76e9912d87a7c543d929425637d7d2fa7a57d1444f94b
```

On Docker Compose, the image digests sit in the `.env` file of the deployment directory, so the developer compares the client value there with the string above. The other image in 3.0.0, the proxy `tunnel-gateway` `v1.0.0`, had a different digest that begins `sha256:c146ff0f`.